**The Claude Tag Bundle I'm adding a credential to has no block rules whatsoever, yet the request fails with `credential_host_restricted`. Is this a bug?**

Probably not, because the check isn't confined to that Bundle. The error is returned when *any* of your Bundles blocks the credential's host on port 443. A block entry, the domain entry that refuses Claude's requests to a host, matches every port by default, so an ordinary block elsewhere is enough to cause it. List the domain entries of each Bundle and look for the host. In Python, for one Bundle:

```python
client = anthropic.Anthropic()

for domain in client.beta.organization.claude_tag.bundles.domains.list(
    "capp_011CZkZjLP1cWxj5EtMmdgbq"
):
    print(domain.id, domain.match.hosts)
```

The Claude Tag API is in beta, for Claude Enterprise organizations only.